Tools listed by a Model Context Protocol (MCP) server are converted before they go into requests to Claude. In the Rust tutorial client built on the rmcp crate, the `MCPClient` struct keeps them as a `Vec<ToolDefinition>`, where `ToolDefinition` is a tool as the Messages API declares it, alongside the open session. The conversion happens after the tools are listed, in the call `convert_tools(&rmcp_tools)`:

```rust
self.tools = convert_tools(&rmcp_tools);
self.session = Some(session);
```